Nothing had changed in the unit-test generator's prompt, model or effort level, yet Thursday's eval score was far below Monday's. The developer, who is trimming Claude API costs, starts looking for a bug in the harness.

Large swings on an unchanged configuration have been measured. In one cost search over model tiers and effort levels, the winning cell passed at 11 of 20 on one repeat and later drew 6 of 20 on the identical configuration. A single repeat is therefore weak grounds for promoting a cell to incumbent, the passing configuration whose cost the remaining candidates must beat. When a cell's margin over the pre-registered quality floor is inside the noise bar, which comes from repeated baseline runs, the cell gets a second run (n >= 2) first. The developer should re-measure the spread on the generator's own eval.